A streaming refusal in the Claude API, which occurs when a safety classifier stops a response, closes the stream in the normal way. No error event is sent, and the stop reason appears only at the end. Events that the client has already received remain unchanged, which means the API has no way to retract text that a user can already see on screen.